**We haven't built an MCP server yet. Is there something small I can put behind the tunnel to see it work?**

Yes. For MCP tunnels on Claude Platform (research preview), save this Python sample as `mcp-tunnel/hello_server.py`:

```python
from mcp.server import MCPServer

mcp = MCPServer("hello-server")


@mcp.tool()
def hello(name: str = "world") -> str:
    """Say hello to someone."""
    return f"Hello, {name}!"


if __name__ == "__main__":
    mcp.run(transport="streamable-http", host="0.0.0.0", port=9000, stateless_http=True)
```

Append a service for it under `services` in `docker-compose.yaml`:

```yaml
  hello-mcp:
    image: python:3.13-slim
    working_dir: /app
    volumes:
      - ./hello_server.py:/app/hello_server.py:ro
    command: sh -c "pip install --quiet mcp && python hello_server.py"
    restart: unless-stopped
```

In `config/mcp-proxy.yaml`, the route `echo: http://hello-mcp:9000` targets this service. The same service definition applies to both installs, with and without programmatic access, and the routed URL is `https://echo.<your-tunnel-domain>/mcp`.